Getting first-party Claude API features on the same day, while going through AWS infrastructure, is possible when Anthropic is the operator of the service. That is the arrangement with Claude Platform on AWS. Its parity with Anthropic's own API is the general rule, with exceptions for certain individual features that have to be looked up one by one.